**When can the leftover fixes start?**

Priya leads a team porting a billing service to a new language. Most of the tests comparing old and new behavior pass, and she wants to start clearing known defects while the last few are sorted out.

Anthropic's Claude Code Migration Kit (GitHub repository anthropics/code-migration-kit-with-claude-code) says to wait. Its prompt for that cleanup, `prompts/06-post-parity.md`, titled "06 — Post-parity burndown", runs only after the Step 6 done-gate and never alongside it.

The done-gate has two conditions. Every parity test must pass, and the original test suite must be re-run clean on the original code. Both counts must be documented in the Step 6 report, which is the prerequisite for the prompt. With a few parity tests still failing, Priya has not met the gate. She finishes Step 6, records both counts, and then runs the burndown prompt.